How much quality did delegation itself cost, apart from the test's scoring rules? Anthropic checked its October 2026 coding benchmark on Claude Managed Agents two ways. Leaving out, for both setups, every attempt stopped by a safety check or voided by the evaluation shrank the shortfall to 1.7 points (4.4 fewer to 1.1 more). Redoing the affected part of a run instead put it at 3.6 (1.0 to 6.3). Some loss remained each time from the headline 4.2 points, which separates Claude Opus 5.5 alone at `medium` from Claude Opus 5.5 with Claude Haiku 5.5 subagents and a delegation prompt.